**Q: I have a pile of stored conversations from Claude Sonnet 5 and Claude Opus 4.8. Will newer models ignore the old thinking blocks? And what if I have to roll back?**

Upgrading keeps them. Every Claude model reads thinking blocks (the reasoning from earlier turns that your code sends back) from Claude Opus 4.8, Claude Sonnet 5, Claude Haiku 4.5, and earlier Claude Opus, Sonnet, and Haiku models.

Rolling back is more limited. The models in that earlier group read blocks only from each other, so Sonnet 5 can't use blocks that Claude Sonnet 5.5 added after your upgrade. Claude Opus 5 reads blocks only from itself and from that earlier group. A block the target model can't use never causes an error: the API drops it for that request and doesn't bill it.